**Comparison: three form-building skills in the Paperform plugin for Claude**

Among the skills in the Paperform plugin for Claude, three have the job of producing a single form. They differ in what they start from and in what kind of form results, according to the plugin's marketplace listing.

| Skill | Starting point | Result | Example requests |
|---|---|---|---|
| build-a-form | A description | A new Paperform form | "make me a form", "build a survey" |
| document-to-form | An uploaded PDF, a document or pasted text | An online Paperform form | "turn this PDF into a form", "make this paper form online" |
| event-registration-with-payment | An event or workshop that needs registrations | A form that collects attendee details and takes payment | "registration form with payment" |

The general-purpose option is build-a-form. It works from a description, refines the form, publishes it after confirmation and shares the live link.

With document-to-form, the content already exists. The user uploads a PDF or document, or pastes text, and the skill turns that material into a Paperform form online. A printed questionnaire is the sort of item that the phrase "make this paper form online" describes.

The most specialised of the three is event-registration-with-payment. It builds a registration form for an event or workshop, and that form both gathers attendee details and takes payment. Like build-a-form, it publishes after confirmation.

To choose between them, ask what is in hand. An idea described in words suits build-a-form, existing material suits document-to-form, and a paid event or workshop suits event-registration-with-payment.